"Are we finished?" a product owner asks the team porting her analytics service. The lead needs an answer that doesn't depend on anyone's impression.

The Claude Code Migration Kit makes the done-gate for Step 6 (Match behavior) explicit, with two conditions that must both hold. Every test in the parity referee, the check that compares the port's behavior with the old code's, has to pass. The original suite must also have been re-run on the original code with zero inherited failures. Both counts are documented in the report, so the lead can show her the numbers.

A redesign migration with no inherited suite uses a different gate. There, the gate is the scenario list of the parity referee that was built, signed off by the human.